The wildcard form `mcp__<server>__*`, with the whole server name, is the Claude Code permission rule to use for an MCP server whose name contains `__` or ends in `_`. For a server named `reports__v2`, that means `mcp__reports__v2__*`. Neither the bare `mcp__reports__v2` nor the shorter `mcp__reports` matches its tools as an allow rule, since Claude Code reads both as rules for a server named `reports`. As deny or ask rules, however, those two names do cover the `reports__v2` tools.

```json
{
  "permissions": {
    "allow": ["mcp__reports__v2__*"]
  }
}
```